Almost every exchange Hana has with Claude Code ends with her typing "shorter, please." Her colleague, a systems architect, has a different habit: he keeps asking for a diagram before any explanation.

An output style serves both. In Claude Code, an output style is a set of instructions that fixes Claude's role, tone, and response format for every response in a session. The sign that one is needed is repeatedly asking Claude to be shorter, to explain more, or to answer in the same format. Hana can choose the built-in Concise style, which gives shorter responses. The architect can use a custom style that answers every question with a diagram first.

Output styles also fit a third case: when Claude should work as something other than a software engineer, the style sets that role for the whole session.